# Upgrade Note: Session Creation After Go SDK 2.16.0 in Claude Managed Agents

Teams that move a Claude Managed Agents (beta) service to a newer `github.com/anthropics/anthropic-sdk-go/v2` release should check one field name in their session code. The typed variant of `anthropic.BetaSessionNewParamsAgentUnion` that selects an exact agent version is spelled `OfBetaManagedAgentsAgents` in Go SDK 2.16.0 and earlier. Later releases call it `OfBetaManagedAgentsAgent`, with no final "s".

This is the call in the newer spelling, for an agent that uses MCP (Model Context Protocol) servers:

```go
session, err := client.Beta.Sessions.New(ctx, anthropic.BetaSessionNewParams{
    Agent: anthropic.BetaSessionNewParamsAgentUnion{
        OfBetaManagedAgentsAgent: &anthropic.BetaManagedAgentsAgentParams{
            ID:      agent.ID,
            Version: anthropic.Int(agent.Version),
        },
    },
    EnvironmentID: environment.ID,
    VaultIDs:      []string{vault.ID},
    AsyncTools: anthropic.BetaManagedAgentsSessionAsyncToolsParamsUnion{
        OfEnabled: &anthropic.BetaManagedAgentsSessionAsyncToolsEnabledParams{},
    },
})
if err != nil {
    panic(err)
}
```

While the file is open, confirm what each of the four fields does:

1. `Agent` says which agent runs. Passing both `ID` and `Version` ties the session to that one version. Code that passes only `OfString: anthropic.String(agent.ID)` does not use the renamed field.
2. `EnvironmentID` receives `environment.ID`, the environment created earlier.
3. `VaultIDs` is a `[]string`. A vault stores credentials, and the vaults listed here hold the ones for the MCP server URLs that the agent declared. One ID is enough for a single vault, and further IDs can be added to the slice.
4. `AsyncTools` is a union. Pointing `OfEnabled` at an empty `BetaManagedAgentsSessionAsyncToolsEnabledParams` struct turns async tools on for this session.

The agent named in `Agent` has to exist before the call, so keep its stored ID available to the request path.